The Claude Cookbook notebook "How to build a RAG system using Claude and MongoDB" (March 6, 2024) covers three areas. The first is setting up the development environment, from installing libraries to configuring a MongoDB database. The second is data handling, which includes creating vector search indexes and preparing data for ingestion and query processing. The third is using Claude models inside the RAG (retrieval-augmented generation) system to produce precise responses based on contextual information retrieved from the database.